A hospital group's IT coordinator turned on **Block other accounts after a member signs in** in the Enterprise Admin Console and expected Claude Desktop to accept only the group's own accounts. On one physician's laptop, an account from an affiliated medical school still gets in, though the school isn't on her list.

With the switch on, Claude Desktop allows accounts in her organization and in the organizations on her **Allowed organizations** list. An additional rule covers shared members. The physician's account is in her organization and also in the medical school's, and the school has the same switch on. Where that account uses Claude Desktop, the school and the organizations on the school's own list stay allowed too. The laptop is behaving as designed.